To discover the method and path of a Zoom REST API endpoint, the Zoom plugin's `build-zoom-rest-api-app` skill points to the domain files in its `references/` folder and calls them the local source of truth. The skill claims alignment with the official inventories for most of those files, not all of them. The inventories are OpenAPI files found at `https://developers.zoom.us/api-hub/<domain>/methods/endpoints.json`, part of Zoom's official documentation site at https://developers.zoom.us/api-hub/, known as the API Hub.